**The `/mnt/memory/` directory**

`/mnt/memory/` is where Claude Managed Agents mounts memory stores, the text collections that persist across sessions. Each attached store gets its own directory there, named with a slug of the store's name: a store called "Demo Memory" appears at `/mnt/memory/demo-memory/`. The exact location is given by `mount_path` on the session's resource. The agent reads and writes these files with its normal file tools, so the agent toolset is required. A note about the mount is added to the system prompt automatically, and writes sync back across sessions that share the store.